**How can I print a change history, with dates, for an agent in Claude Managed Agents? Using the Ruby gem.**

List the agent's versions. Every update that changes an agent creates a new version, and the Ruby SDK exposes them under `client.beta.agents.versions`. Pass the agent ID to `list`, then call `auto_paging_each` to walk through all of the results:

```ruby
client.beta.agents.versions.list(agent.id).auto_paging_each do |version|
  puts "Version #{version.version}: #{version.updated_at.iso8601}"
end
```

Each item in the block carries a `version`, which identifies it, and an `updated_at` timestamp. Calling `.iso8601` on the timestamp formats it as an ISO 8601 string, so each printed line pairs a version with its date.